How does Claude Haiku 4.5 know that it has 200k tokens of context to work with? The Claude API tells it on every request by adding the figure to the system prompt, and it does the same for Claude Sonnet 4.5, whose window is also 200k tokens. You write none of this yourself. The injected text is the token budget tag:

```xml
<budget:token_budget>200000</budget:token_budget>
```

This tag belongs to context awareness, which no other model has. For an explicit budget elsewhere, use task budgets (beta) on a model that supports them. Note that Anthropic-operated platforms have retired Claude Sonnet 4.5; partner-operated platforms retire models on their own schedules.